**Recipe: a per-connection preview buffer for Claude Managed Agents in Python**

This recipe renders assistant text from a Claude Managed Agents (beta) session while the model is still producing it. First open the session stream with live previews, using the Python SDK's `event_deltas` list, which corresponds to the `event_deltas[]` query parameter:

```python
stream = client.beta.sessions.events.stream(
    session_id=session.id,
    event_deltas=["agent.message"],
)
```

The class below shows the logic on events parsed into dictionaries. `ui` is your own display object.

```python
class PreviewBuffer:
    def __init__(self, ui):
        self.ui, self.pending = ui, {}

    def handle(self, event):
        kind = event["type"]
        if kind == "event_start":
            self.pending[event["event"]["id"]] = {}
        elif kind == "event_delta":
            parts = self.pending[event["event_id"]]
            index = event["delta"]["index"]
            parts[index] = parts.get(index, "") + event["delta"]["content"]["text"]
            self.ui.draft(event["event_id"], parts)
        elif kind == "agent.message":
            self.pending.pop(event["id"], None)
            self.ui.final(event["id"], event["content"])
        elif kind == "span.model_request_end":
            for event_id in self.pending:
                self.ui.close(event_id)
            self.pending.clear()
```

The first two branches accumulate: an empty entry per announced `id`, then text appended under `(event_id, index)`. The third reconciles by dropping the draft and showing the content of the buffered `agent.message`, the complete event with the matching `id`. The fourth cleans up after turns that fail or are interrupted, where the buffered message may never come but `span.model_request_end` does.

To follow a subagent as well, open that subagent's thread stream, since its previews never appear on the session-level stream, and give the new connection a separate `PreviewBuffer`. The Python SDK also ships a helper that implements this pattern.